`o-xxxxxxxxxx` appears in the published copy of `customer-bucket-setup.tf` as a stand-in for Anthropic's AWS organization ID, which makes that copy suitable for reading only. To create an Enterprise Frontier Safeguards (EFS) Amazon S3 bucket, apply the file that the Claude Console gives you, exactly as it is. You need Terraform 1.5 or later, AWS provider 5.x or 6.x (constraint `>= 5.0, <= 6.75.0`) and credentials for the AWS account that will own the bucket. Use one directory per bucket, containing only that file, and read each plan before applying it.